Before an airline's crew-rostering teams share one outbound proxy to the Claude API, its author wants a checklist of what must survive the trip upstream. The teams use Claude Opus 5.5, which has preserved thinking: changes to the system prompt, tools or earlier messages can invalidate later thinking, fail the prefix check and bring a 400 error.

Three things on the request side need to pass through untouched:

- **The `anthropic-beta` header**, as sent. Dropping it while forwarding the `thinking.block_binding` setting causes a 400 error.
- **`thinking.block_binding`**, as sent. Without it and the `thinking-binding-controls-2026-08-01` beta, callers cannot choose `"drop_block"`.
- **Each `role: "system"` message**, in its original position. Moving one into the top-level `system` field invalidates the thinking already in the conversation.

The same list applies to client libraries and gateways.